Cyclists ask a ride-planning app about two cities at once, but its interface animates a single lookup per step. The developer fears a rewrite of the Python request.

Only one argument has to be added. Passing `tool_choice` with `disable_parallel_tool_use` to `client.messages.create` turns off parallel tool use in the Claude API, and `model`, `max_tokens`, `tools` and `messages` stay as they are:

```python
client = Anthropic()

response = client.messages.create(
    model="claude-opus-5-6",
    max_tokens=1024,
    tools=[{
        "name": "get_weather",
        "description": "Get the current weather in a given location",
        "input_schema": {
            "type": "object",
            "properties": {"location": {"type": "string"}},
            "required": ["location"],
        },
    }],
    tool_choice={"type": "auto", "disable_parallel_tool_use": True},
    messages=[{
        "role": "user",
        "content": "What is the weather in San Francisco and New York?",
    }],
)
```

Although the question names two cities, `claude-opus-5-6` now calls at most one tool in each response. Because the type is `auto`, it can also reply in plain text with no tool call.